**Q: Who did Anthropic feature in its Base44 story about Claude Fable 5, and when did it come out?**

Anthropic's customer story "Working at the frontier: Why Base44 trusts Claude Fable 5 with their most challenging engineering work" is dated July 15, 2026. It featured Yoav Orlev, Head of Product at Base44, a vibe-coding platform for building full stack apps and websites. Orlev joined Base44 as its first employee, and by the time of the story he had seen his team build on every Claude model since Sonnet 4. In the piece he explained why he thought Claude Fable 5 was the first model that reasons about software the way a senior engineer would, and what that freed the rest of his team to build.